Either the copyright owner or someone authorized to act on the owner's behalf can report a Claude user's alleged infringement to Anthropic, but the claimant must declare in writing that they hold one of those roles. They must also declare that the notice's information is accurate. Both points are affirmed in the statement made under penalty of perjury, which every written copyright infringement claim to Anthropic has to include.